A client assertion can have correct claims and still be rejected by `auth.claude.com` because of how the identity provider signed it. In the Claude Platform OAuth beta, a JWT marked `none` is turned away, as is one using HMAC (`HS256`, `HS384`, `HS512`) or any other unlisted algorithm. The accepted set matches Workload Identity Federation's: the RS group (`RS256`, `RS384`, `RS512`), the ES group (`ES256`, `ES384`, `ES512`) and the PS group (`PS256`, `PS384`, `PS512`).